**Keeping Claude Code spending inside the plan allocation**

To keep Claude Code usage strictly within what an individual Pro, Max, or Ultra plan includes, a subscriber waits for the usage period to reset and says no to an offer Claude Code may present along the way. That offer is the option to continue with API credits. Accepting it moves the usage onto standard API rates, a billing scheme separate from the subscription's pricing.